Institutional knowledge that has to be applied consistently needs a different home from material that fits in a prompt or in CLAUDE.md, the project context file Claude Code reads each session. Anthropic's AI-native SDLC playbook draws that line as a rule of thumb. For the knowledge that demands consistency, it wants explicit instructions kept under version control, applied broadly, and revised in one central place whenever the policy changes. The playbook's mechanism for this is the skill, which it calls the way an organization makes such knowledge operational.